Where a table lives, what one row represents, its primary key, how often it updates and which column partitions it are the opening details given for a table in the sample ShopCo skill from Anthropic's `data` plugin. A Column/Type/Description/Notes table follows, noting for instance that `customer_id` is NULL for guest checkout. Relationships come next, such as the join from `FCT_ORDERS` to `DIM_CUSTOMERS` on `customer_id`, and then sample queries. This is the format of `references/orders.md`, the example domain reference file that `data-context-extractor` generates for the fictional company.